`claude.fileId` is a random identifier that Claude for M365 writes into an Excel, PowerPoint, or Word document, as an add-in setting, when the task pane opens. It lets the add-in recognize the file after a rename or a Save As, and reopen the user's most recent conversation in that file when the pane next opens there. A copy made with Save As keeps the same identifier. In a copy, or in the same file under another name or folder, the pane offers the earlier conversation rather than reopening it.